The platform an organization uses decides how it can stop Anthropic's reviewers from examining automated safety findings, a process called Anthropic Human Review. For Claude Models on Google Cloud (Anthropic managed) and Claude Platform on AWS, no route exists other than adopting Enterprise Frontier Safeguards. On Claude Platform itself, the review can be switched off without leaving Anthropic-managed storage, and the feature that allows this is Enterprise Data Controls, which is in beta.